A developer building scheduling tools for a chain of gyms has token checks working on his MCP server. Now he wants his code to know which client made a call and what scopes it holds. In v2 of the MCP TypeScript SDK, the verified `AuthInfo`, the object his token verifier returns with fields such as `clientId` and `scopes`, is delivered in two places. The server factory receives it as `createMcpHandler(({ authInfo }) => ...)`, and tool handlers read it from their context argument as `ctx.http?.authInfo`:

```typescript
async ({ user_id }, ctx) => {
  const authInfo = ctx.http?.authInfo; // undefined on stdio
  // ...
}
```

The value is undefined on stdio, the local transport over stdin and stdout. If the same tools are served both over Streamable HTTP and over stdio, his handlers have to allow for its absence.